**Q: I ranked the Claude models by per-token price in a spreadsheet and crossed off the expensive ones. Is that a fair way to shortlist?**

Per-token price lists do not predict which model is cheapest for the job. Price each candidate in cost per completed task, measured on your own Claude API traffic, and keep the larger model at reduced effort on the list.

One of Anthropic's coding subsets shows how far the two measures diverge. A model with twice the token prices of the tier below it, run at `low` effort, matched that lower model at its default effort for about 7% more per solved task. A spreadsheet of token rates would have suggested double the cost.